**How to ask Anthropic to approve where a Claude connector stores files**

Getting storage hosts approved for file transfers (a feature built on an experimental MCP extension) takes an account able to manage the connector's Connectors Directory listing. Some organizations see a message that requests aren't available, and they send the hosts and the name of the listing to `directory@anthropic.com`. Everyone else submits in the developer portal at claude.ai/directory/manage: open the connector, choose **Settings**, use the **Add hosts** (**+**) button, type in the hosts, and finish with **Submit for review**. That button for adding hosts sits under **File hosts**.